Claude Opus 5 sits between two reference points on Claude Platform. Against Claude Opus 4.8 it is a step-change in capability and a drop-in upgrade, with the same feature set and the same $5 input / $25 output per million tokens. Against Claude Fable 5.1 it costs half as much, though the Fable models remain the highest-capability tier. Opus 5 targets complex agentic coding and enterprise work, and is strongest on deep reasoning, agentic and long-horizon work, and test-time compute scaling.